Dario, a freelance web developer, wants harmless commands like listing a folder waved through right away in Claude Code, while anything more involved gets a closer reading.

The example `quick-check.sh` in the plugin-dev toolkit's "Advanced Hook Use Cases" reference (hook-development skill) splits the work this way. It is a command hook, a script, configured beside a prompt hook, which hands a prompt to the LLM:

```bash
#!/bin/bash
input=$(cat)
command=$(echo "$input" | jq -r '.tool_input.command')

# Immediate approval for safe commands
if [[ "$command" =~ ^(ls|pwd|echo|date|whoami)$ ]]; then
  exit 0
fi

# Let prompt hook handle complex cases
exit 0
```

When the Bash command matches `^(ls|pwd|echo|date|whoami)$`, the script exits 0 at once. For any other command it exits 0 as well, so that the prompt hook handles the complex cases. As the reference describes it, the command hook quickly approves obviously safe commands, and the prompt hook analyzes everything else.